A team whose application still runs on Java 8 can call the Claude API with the same SDK calls as a team on JDK 25. Nothing about the API calls varies across supported JDK versions, and support begins at Java 8 and extends to later releases. This requirement, Java 8 or later, belongs to the Anthropic Java SDK, the library distributed as `anthropic-java`.